**After I kill a leaked environment key, does it keep working until the worker restarts?**

*I assumed a running worker checks its key once at startup and stays authenticated after that. This is Claude Managed Agents with self-hosted sandboxes.*

That assumption is wrong. In Claude Managed Agents (beta), revocation of the environment service key, `ANTHROPIC_ENVIRONMENT_KEY`, is validated on every request. A revoked key therefore stops working at the worker's next call, whether or not the process has restarted.

This key is what authorizes a self-hosted worker to poll its environment's work queue and submit results back to sessions. Your own worker's next call with the revoked key is affected too, so it needs the replacement. If you suspect exposure, revoke the key and generate the new one immediately.